For channels, Claude Tag read-only mode blocks setup in claude.ai's administrative settings while the mode is on. Removing a channel from Claude Tag is blocked too, with one exception: a channel that has a setting that stops the Claude Tag API from removing it. Deleting the channel in Slack is allowed, and doing so also removes it from Claude Tag. The Claude Tag API is in beta and open only to Claude Enterprise organizations.